**Two separate controls for outbound access in a self-hosted agent**

An audit of where a self-hosted Claude Managed Agents (beta) agent can connect has to check two places. Traffic from the sandbox follows whatever the developer's firewall or VPC allows. Web lookups made by the built-in web tools take a different path, since they run on Anthropic's servers in both environment types and no rule on your network applies to them. Limiting those lookups means disabling the tool or giving it `allowed_domains` / `blocked_domains`, done per tool for `web_search` and for `web_fetch`.